To teach auto mode in Claude Code about a particular environment, a user needs `autoMode.environment` entries, and Claude Code can draft them. A guided setup reads the project along with the recent sessions the user has had in it, and then proposes the entries as a draft. That guided setup is run with the command `/auto-mode-setup`.